Moving an agent from the Claude API to Claude Platform on AWS does not change the release status of tool result clearing or thinking block clearing: beta in one place, beta in the other. The status is identical on Amazon Bedrock, on its bedrock-runtime variant, on Microsoft Foundry, and on Claude Models on Google Cloud in both Anthropic managed and Google managed forms. The feature behind both kinds of clearing is context editing.